Handwritten work is common in most classrooms, so a grading platform has to be able to read it. An accurate digital copy of a physical assignment keeps the student's formatting, spelling errors and grammar mistakes as they were written. According to its CTO Owen Morgan, the education company Dolly produces such copies for teachers by turning handwriting into digital text with Claude's vision features (model version unspecified).